`mcp-tunnel` is the name that Helm commands for checking a Claude Enterprise MCP tunnel use by default, along with `values.yaml`. An install with another name substitutes it for `mcp-tunnel` in every step and command, including those in related procedures. Docker Compose commands run in the install's deployment directory. Argo CD and `kubectl apply` installs, Kustomize included, use the Helm instructions wherever their tool has none of its own. These rules hold unless a particular step says otherwise.